Home brewers chat with a Python troubleshooting assistant about cloudy batches and stuck fermentation. Its developer labels each chat in the traces by handing `with_options()` a dict that holds nothing but the chat's ID. The label appears, but the prompt text that the client was configured in code to record is gone.

In the Anthropic Python SDK, `with_options()` returns a copy of the client and replaces the whole `open_telemetry` option. It does not add a key to the existing settings. Unpacking `client.open_telemetry` first carries those settings into the copy, and the request is chained on it:

```python
message = client.with_options(
    open_telemetry={**client.open_telemetry, "conversation_id": "conv_42"}
).messages.create(
    model="claude-opus-5-6",
    max_tokens=1024,
    messages=[{"role": "user", "content": "Hello, Claude"}],
)
```

`conversation_id` links several calls into one conversation and is written to `gen_ai.conversation.id`. It is exported in both content modes, so it should hold no personal data or secrets.